**From unfamiliar C code to a JSON bug report in four stages**

Hunting memory-safety bugs with an agent can be split into four jobs: model the threats, find candidate bugs, triage them, and report them as structured data. The first job is a conversation, handled by a single multi-turn `ClaudeSDKClient` session, and each remaining job gets its own one-shot `query()` call. Exploring the code is left to the file tools built into Claude Code. This design in the Claude Agent SDK for Python is the Claude Cookbook's vulnerability detection agent of April 22, 2026, and pointing it at real code requires authorization.